Screenwriters use a script-coverage tool that works through a full season of episodes in one long session. The developer wants the timeline view to mark the moments when earlier conversation was condensed, and so far she has been guessing from token counts.

Claude Managed Agents announces those moments directly. It emits `agent.thread_context_compacted` when the conversation history was summarized to fit the context. The event includes `pre_compaction_tokens`, which shows how much was squeezed. Its basic form is:

```json
{
  "id": "sevt_abc123",
  "processed_at": "2026-03-24T14:05:15.787Z",
  "type": "agent.thread_context_compacted"
}
```

The tool can watch for this `type` on `GET /v1/sessions/{id}/events/stream`, or find it by polling `GET /v1/sessions/{id}/events`. It can then place a marker at `processed_at` and print `pre_compaction_tokens` beside it. A reviewer puzzled by a note on episode nine can check whether the history had been summarized shortly before.